**Q: Writing error handling around session forking. Which exceptions should I expect?**

Two exception types come out of `fork_session()`, the Python Agent SDK (`claude-agent-sdk`) function that copies a session's transcript into a new session.

`ValueError` covers these cases:

- `session_id` is not a valid UUID.
- `up_to_message_id`, the optional ID of the last message to copy, is not a valid UUID.
- The session contains no messages.
- No message in the transcript has the `up_to_message_id` you gave.

`FileNotFoundError` is raised when the session itself cannot be found.

```python
from claude_agent_sdk import fork_session

try:
    forked = fork_session("550e8400-e29b-41d4-a716-446655440000")
except ValueError as err:
    print(f"cannot fork: {err}")
except FileNotFoundError:
    print("session not found")
```